**Laying out a plain text document with a side note**

A hobbyist programmer, Tomasz, wants a bot that answers questions from a pet shop's rewards rules and shows which sentences back each answer. He also has a note about the rules to pass along, and he is unsure which keys nest where.

He needs a plain text document block with Claude API citations turned on. Citations point answers back to supplied documents and are supported on all current Claude models. As a Python dictionary:

```python
{
    "type": "document",
    "source": {"type": "text", "media_type": "text/plain", "data": "<document text>"},
    "title": "Loyalty Program Details",
    "context": "<note about the document>",
    "citations": {"enabled": True},
}
```

Only the text's type, `media_type` and `data` sit inside `source`. The `title`, the `context` note and the `citations` switch belong to the outer block. Claude may use the `context` note, but it cannot be cited.